A board member at a craft brewery, Samuel, does not want to wade through dollar amounts. His question is whether the company kept a larger share of its sales as profit this period than last.

The income statement template in the financial-statements skill, from the finance plugin in Anthropic's knowledge-work-plugins repository, answers this with three margin lines, each a percentage placed directly beneath the profit figure it relates to. Gross margin appears under gross profit, operating margin under operating income (loss), and net margin under net income (loss). Each is shown for two columns, the current period and the prior period:

```
  Gross Margin                XX.X%      XX.X%
  Operating Margin            XX.X%      XX.X%
  Net Margin                  XX.X%      XX.X%
```

Samuel reads each pair left to right to see which margins rose or fell. The skill does not provide financial advice, and qualified financial professionals should review the statement before use in reporting.